**Worked example: three parts in one forwarded thread**

This example applies the intake form contract of the claude-for-manufacturing plugin (anthropics/claude-plugins-official) to a hypothetical RFQ, or request for quotation. Suppose a customer forwards an email thread with three attachments, one per part, and the real requirement is several messages down. Buried requirements are among the inputs the form was designed to absorb, along with spreadsheets lacking drawings, portal exports, phone photos of marked-up prints and PDF drawing packages. RFQs have no standard format, so the form gives them a single shape.

**Shape of the record.** Three attachments do not make three inquiries. The form holds one inquiry with three line-item rows, one per part. Each row has its own `required_delivery` date because lines can differ. If one part is a repeat part, the optional `eau` field can hold its estimated annual usage.

**Line 1.** Material is stated and the work suits the plant. Its `line_recommendation` is `bid`, and an estimator moves `line_bid_decision` from `draft` to `confirmed`.

**Line 2.** The customer never named a material, so `material` is null. The `quote-build` skill blocks this line.

**Line 3.** This part deserves a different answer, so `line_recommendation` is `no_bid` for this line alone. The estimator sets `line_bid_decision` to `declined`.

**Result.** `quote-build` quotes line 1 and lists line 2 as blocked, since one missing material does not stop the other lines. It leaves line 3 unquoted, because it quotes a line only when the decision is not `declined`. Only an estimator can move `line_bid_decision`, a required field whose values are `draft`, `confirmed` and `declined`.